Polling for MCP events can continue across a server restart with no gaps when the cursor that clients hold is the upstream system's own durable position. A Kafka offset, Stripe `/v1/events`, Kubernetes `resourceVersion` and Gmail `historyId` all provide such a position. For servers that wrap upstreams like these, SEP-3415 (the MCP Events Extension, created 2026-10-05, non-normative SDK guidance) says authors SHOULD favor a check function that asks the upstream directly. The alternative, an emit-only event type, has cursors that a restart invalidates.